Narrowing a list of pull requests by author, status, branch or repository is one job a Claude Code user can hand to a marketplace plugin. The same set of tools opens detailed code reviews and runs searches over every piece of feedback the review agent has produced. These tools belong to the Greptile plugin, which links Claude Code to Greptile, the AI-powered code reviewer that integrates with GitHub and GitLab.